`BetaCloudConfigParams`, `BetaLimitedNetworkParams` and `EnvironmentCreateParams` share one package in the Anthropic Java SDK, `com.anthropic.models.beta.environments`. Together they create a Claude Managed Agents (beta) environment: the first holds the cloud configuration, the second the limited-networking settings, and the third the create request with its name and config.

```java
import com.anthropic.models.beta.environments.BetaCloudConfigParams;
import com.anthropic.models.beta.environments.BetaLimitedNetworkParams;
import com.anthropic.models.beta.environments.EnvironmentCreateParams;
```